Video Creation Skills is a plugin listed in the Claude plugin marketplace on claude.com. With it, Claude makes videos that are branded and narrated, and that carry word-synced captions, meaning on-screen text timed to each word as the narration speaks it. The marketplace listing opens its description of the plugin with the phrase "Branded, narrated videos made by Claude".